A small-business owner who runs a language school has asked several tools how to add Zoom to her site, and each gave her a long list of products to sort through herself. She wants to be told what to use, and she doesn't want a questionnaire before she gets an answer.

The Zoom plugin's `start` skill for Claude, in anthropics/knowledge-work-plugins, has two operating rules that address this. The first reads "Prefer one clear recommendation over a product catalog dump." The second reads "Ask a short clarifier only when the route is genuinely ambiguous." The route is the implementation skill her request should go to. If she runs `/start` and her description points plainly to one route, Claude is instructed to recommend it; a brief question is reserved for cases where the route is truly unclear.